Claude Marketplace, the place where teams find partner tools and services for Claude, was expanded with new partner agents and products, according to an entry that Anthropic posted in the Claude changelog on November 4, 2026. The additions covered four kinds of work: security, developer infrastructure, creative, and productivity. With them, Anthropic said, the Marketplace held over 25 partner agents and products.